**Which beta flag and API version string go with the environment archive request?**

Use `anthropic-beta: managed-agents-2026-04-01` and `anthropic-version: 2026-10-21`. That pair appears in every documented request to the Claude API's Archive Environment endpoint, which is in beta and lives at `POST /v1/environments/{environment_id}/archive`. The values are the same whether the request goes to api.anthropic.com, to Claude Platform on AWS, or to Google Cloud (Anthropic managed). In curl, the two flags are:

```bash
-H 'anthropic-version: 2026-10-21' \
-H 'anthropic-beta: managed-agents-2026-04-01' \
```

The endpoint's reference marks both headers as optional, yet the examples for all three platforms include them, so copying them exactly matches the documented usage.